**A turn that ends before the agent has answered**

Sometimes an `anthropic.session.turn` span in a Claude Managed Agents OpenTelemetry trace closes without a final answer, and a second turn span follows. Between them sits a span like `anthropic.custom_tool_use list_issues` and another `sessions.events.send` request. This pattern means that the model requested a custom tool, the SDK's session tool runner ran it, and the result it sent started the second turn. To confirm, check the first turn's stop reason, which is `requires_action`.